An SSH session in Claude Desktop can be refused because of a jump host that it passes through, with an error naming the host that has to be added. In third-party (3P) deployments this followed a breaking change in v3.1623.0 on 2026-10-20. Every `ProxyJump` host, and the host in any `ProxyCommand` written `ssh -W %h:%p host`, needs its `HostName` listed in the beta setting `sshHostAllowlist`.